Custom skills are the skills you create yourself in the Claude apps for specialized workflows. Typical uses include generating emails, applying brand guidelines, and integrating with your issue tracker. Each one is a directory of instructions, scripts, and resources with a `SKILL.md` file that defines when it should be activated and what instructions Claude should follow. They don't move with you when a personal account migrates to a Team or Enterprise organization.